A standalone Claude Console organization is one with no parent organization. Such an organization cannot create a Compliance Access Key. The Compliance API's content endpoints, such as those for chats and files, require scopes that only a Compliance Access Key can carry, so those endpoints are not available to a standalone Claude Console organization.